Before committing to a roadmap, the tech lead of a museum audio-guide app asks whether picking a newer Claude model would get repository access for her agent out of beta.

The model makes no difference here. GitHub access in Claude Managed Agents, which covers mounting a repository into a session sandbox and connecting the GitHub MCP server for pull requests, has beta status on every model. An agent on `claude-opus-5-6` and one on `claude-haiku-4-5-20251001` fall under the same status.

Using the feature requires a beta header, the mechanism that opens experimental features before they become part of the standard API. For GitHub access the required value is `managed-agents-2026-04-01`. In the Python SDK, the related calls sit under `client.beta`, for example `client.beta.agents.create` and `client.beta.sessions.create`.